**Claude Haiku 5.5 vs. Claude Mythos 5.1: anything different besides cost?**

Two listed traits differ. Claude Haiku 5.5 has a default effort of `medium` on the Claude API, where Claude Mythos 5.1 has `high`. Haiku 5.5's thinking is listed as "Adaptive", without the "always on" label that Mythos 5.1 carries. Adaptive thinking means that the model decides how much to think, steered by effort.

The two match on a 1M-token context window, a 128K maximum output on the synchronous Messages API and a June 2026 reliable knowledge cutoff. Claude Haiku 5.5 is priced from $0.10 input and $0.50 output per million tokens, and "from" marks those as starting prices. Claude Mythos 5.1 costs $10 and $50 and is available only to verified organizations.